**How to review transaction-level TRES reports with the tres-report-analyzer playbook**

These steps follow the analysis playbook of `tres-report-analyzer`, a skill in the TRES Finance plugin for Claude Code that analyzes TRES report XLSX exports. They are the checks Claude is told to run on the raw_data tab of three reports.

For a Transaction Ledger export (`BASIC_RAW_TRANSACTIONS`):

1. State the total number of transactions and the dates they span.
2. Group them by classification, such as trade, transfer, fee, deposit and withdrawal.
3. Pick out the five largest transactions by fiat value.
4. Count internal transactions against external ones.
5. Measure volume by day or week in order to spot unusual spikes.
6. Count the unclassified transactions and list them.

For a Cost Breakdown export (`COST_BREAKDOWN_RAW_TRANSACTIONS`), complete those six steps first and then continue:

7. Count the disposal transactions that come with lot detail.
8. Confirm that lots were used in the order the declared method requires. With FIFO, the oldest lots go first.
9. Identify any disposal that lacks lot data.
10. Count the disposals that drew on lots acquired in another wallet, which the playbook calls cross-wallet lot consumption.

For a Rollup Breakdown export (`ROLLUP_BREAKDOWN`), use a separate and shorter list:

1. Count the original transactions and the rollup parents.
2. Add up the individual transaction amounts and verify that they match the rollup total.
3. Give the date range of the underlying transactions.
4. Find the rollup that has the most individual transactions behind it.